**Security, legal and urgent tickets: one "sensitive" bucket, or are there example categories for these when routing with Claude?**

Anthropic's example intent categories for ticket routing keep them as three separate groups:

* **Security concerns:** data privacy inquiries, suspicious activity reports and security feature assistance.
* **Compliance and legal:** regulatory compliance questions, terms of service inquiries and legal documentation requests.
* **Emergency support:** critical system failures, urgent security issues and time-sensitive problems.

Security appears in two places. A customer asking for help with a security feature fits security concerns, while an urgent security issue fits emergency support. Spell out boundaries like that one, since how well Claude routes tickets is directly proportional to how well-defined the categories are. The lists are examples to adapt to your own support system.